The expand button is an icon that Claude shows above an inline MCP App view, that is, a rendered instance of the app's UI inside the conversation. A user clicks it to open the view in the side panel next to the conversation, or full screen where the panel can't open. Claude shows no expand button for a view whose `availableDisplayModes` list is empty or leaves out `fullscreen`, and a missing button can also mean that the organization doesn't have the side panel.